**`fallbacks: "default"` and refusal handling on Claude Fable 5.2**

`fallbacks: "default"` is an optional setting worth considering for Claude Fable 5.2 requests that may be refused. It is in beta on the Claude API and on Claude Models on Google Cloud (Anthropic managed).

```text
fallbacks: "default"
```

Separately from that option, an application on Claude Fable 5.2 should handle responses whose `stop_reason` is `"refusal"` and read `stop_details.category`, the field that gives the refusal category.